# Why the same missing resource produces different 404 text in the Claude Compliance API

Claude Compliance API errors arrive as a non-2xx status plus a JSON body whose `error` object holds a `type` and a `message`. For missing projects and project documents, the status is 404 and the type is `not_found_error`, but the message changes with the endpoint that was called.

| Resource | Endpoint | Message |
| --- | --- | --- |
| Project | detail, attachments, collaborators | `No project is found with the provided id.` |
| Project | `DELETE /v1/compliance/apps/projects/{project_id}` | `No project found with provided id, or it has already been deleted.` |
| Project document | content, metadata | `No project document found with the provided id.` |
| Project document | `DELETE /v1/compliance/apps/projects/documents/{document_id}` | `No project document found with the provided id, or it has already been deleted.` |

In both pairs, only the delete endpoint adds the clause about an earlier deletion. The two document messages report that the document ID does not exist or has been deleted. They concern text project documents, whose IDs look like `claude_proj_doc_...`, and they do not apply to project files.

Client code should normally branch on the status code and `error.type`, which are part of the API contract, because messages might be reworded over time. Some responses cannot be separated that way. The endpoints for local sessions (sessions that run on users' machines) can answer `Local session not found.` or `Local sessions are not available.`, and both are 404s of type `not_found_error`. For that pair, the message text is the only thing that distinguishes one from the other, so a handler has to read it.